**Approving each edit, or letting edits through**

Two students share a capstone project. Lena is new to the codebase and wants to see every change before it lands. Marcus is adjusting button styles and is tired of clicking approve on dozens of tiny edits.

Both use Claude Code Desktop, the Code tab of the Claude desktop app, where the permission mode sets how much Claude can do without asking. Lena should use **Manual**: Claude asks before editing files or running commands, and it shows a diff of exactly what will change with buttons to approve or decline. Marcus should use **Accept edits**: Claude auto-accepts file edits for faster iteration, and an indicator such as `+12 -1` lets him review them in the diff view afterward. The current mode appears in the row under the prompt box. Each needs a Pro, Max, Ultra, Team, or Enterprise subscription.